Read-only access for Claude Code, Claude Desktop and Cursor to someone's own Postgres or SQLite database runs through a local MCP server provided by the Supersql app on a Mac. The skill that deals with this arrangement, as listed with the Supersql plugin in the Claude marketplace, is named supersql-agents.